An overnight agent that cleans up a product catalog occasionally stalls without an answer. Its Python loop resumes work after the API stops to condense history, yet some stops slip past the check.

The agent uses threshold compaction, the beta `compact_20260112` edit in the Claude Messages API (header `compact-2026-01-12`), with `pause_after_compaction` set to `True` so the API halts after the summary step. The loop detects pauses like this:

```python
if response.stop_reason == "compaction":
```

That test is incomplete. When safeguards block the summary, the API pauses with the stop reason `refusal`, and the condition is false. The reliable way to catch every pause is to look in `response.content` for the block whose type is `compaction`. If that block's `content` is `None`, no summary was written, so the loop keeps the original messages when it continues.